One latency figure covering both an interactive path and a nightly job gives a misleading picture of a Claude API application. When the code contains several kinds of traffic like these, each is profiled by itself, its possible changes are ranked by themselves, and its results are reported apart from the others. Keeping the kinds of traffic apart in this way avoids the blended number.